**Flights and hotels in one agent, each with its own schema**

A travel agent built on `claude-opus-5-6` needs different arguments for flights than for hotels, and both sets should be validated. With the Claude API's Python SDK, define each tool as a separate object schema and pass both in `tools`:

```python
flights = {
    "name": "search_flights",
    "strict": True,
    "input_schema": {
        "type": "object",
        "properties": {
            "origin": {"type": "string"},
            "destination": {"type": "string"},
            "departure_date": {"type": "string", "format": "date"},
        },
        "required": ["origin", "destination", "departure_date"],
        "additionalProperties": False,
    },
}
hotels = {
    "name": "search_hotels",
    "strict": True,
    "input_schema": {
        "type": "object",
        "properties": {
            "city": {"type": "string"},
            "check_in": {"type": "string", "format": "date"},
        },
        "required": ["city", "check_in"],
        "additionalProperties": False,
    },
}

client = anthropic.Anthropic()
response = client.messages.create(
    model="claude-opus-5-6",
    max_tokens=1024,
    messages=[{"role": "user", "content": "Plan a trip from New York to Paris on June 1, 2026"}],
    tools=[flights, hotels],
)
```

What switches on strict tool use is the `"strict": True` key, repeated in every tool definition.